# How to recover from an Inference hooks denial in Cowork and Claude Tag

Inference hooks let a Claude Enterprise organization check governed requests on its own AI security server, which allows or denies each one before inference. A single hook governs conversations in all of the organization's Claude products, among them claude.ai, Cowork, Claude Code, Claude for Microsoft 365, Claude Tag and Claude in Chrome. It applies on the web, in the desktop and mobile apps, in the CLI and in Slack. File checks (beta), which examine some claude.ai uploads, have narrower reach.

Recovery follows one principle. Since the app sends the entire conversation with each request, denied content keeps reaching the server, and a server that judges the entire transcript keeps refusing. The content, and any file that Claude would reread, must be gone from the next request.

## Cowork

1. Find where the denied content is.
2. If it is in the text of your latest message, edit that message. Attached files are resent with the edit.
3. If it is in a file or an earlier message, select **New task**.

**Restart from here** removes nothing, because it resends the whole message unchanged.

## Claude Tag in Slack

1. Edit the denied Slack message. If the message is a reply, delete it instead.
2. Go to where Claude was answering: the thread, or the top level of the channel.
3. Send this command on its own:

```
@Claude !restart
```

Keep this order. The new session rereads the messages that remain in Slack, so a restart sent before the edit or deletion picks up the denied content again.